An administrator at a university tracks skill adoption by team and stores results under each team's readable name. After a reorganization removed one team, its historical rows landed under a blank label.

The stable key in Get Skill Usage (`/v1/organizations/analytics/skills`, Claude Enterprise, `read:analytics` scope) is the group's id. When a request includes `group_by[]=rbac_group_id`, and only then, each row carries `rbac_group_id`, a tagged identifier of the form `rbac_group_...` spelled as the spend-limits API spells it. Beside it, `rbac_group_name` gives the display name when name resolution is available, and is null if the group has been deleted or its name could not be resolved.

She should key her table on `rbac_group_id` and use the name as a label. Users count toward every group they held during each covered UTC day, so group rows can sum above organization totals.